Anthropic's `stakeholder-summary` skill (commercial-legal plugin, claude-for-legal repository) covers the case where an upstream contract review named approvers but no drafts from `escalation-flagger`, the skill that routes findings, are in the folder. Claude is told to treat the routed count as M = 0. The escalation reconciliation block then lists all N named approvers as unrouted. The skill closes the rule with a short statement: "That is the finding."